**Design note: the handoff from Haiku extraction to Opus synthesis**

**Context.** The pipeline follows the Claude Cookbook recipe "Using Haiku as a sub-agent" (published March 13, 2024), written in Python against the Claude API. One question has to be answered from several PDFs, in this case Apple's four fiscal 2023 quarterly statements.

**Division of labor.** Extraction belongs to sub-agents, meaning Claude Haiku 5.5 calls that work through the PDFs concurrently. Their results are combined, and Claude Opus 5.5, the more powerful model, receives the combined text along with the user's question and composes the answer.

**Handoff format.** Each extract is delimited and labeled in the combined text. An XML-style `info` tag surrounds it, and a `quarter` attribute names the period, as in `<info quarter="Q1">...</info>`.

**Synthesis call.** The final step is one request, where `client` is an `Anthropic()` client and `messages` holds the question and the tagged extracts:

```python
response = client.messages.create(model="claude-opus-5-5", max_tokens=4096, messages=messages)
```

**Missing information.** The sample run shows a gap in the documents passing through both stages. Apple's Q1 FY2023 statements had no management discussion and analysis (MD&A), the commentary that typically explains what drove sales changes. For the key contributors to those changes, the Claude Haiku 5.5 sub-agent wrote "Not reported in this document." Claude Opus 5.5 kept that limit visible in its final answer. It added a caveat that the contributors it listed were derived from the reported category and segment figures and were not management's stated reasons.